**Q: I'm looping over results from Claude's Message Batches API in Python and expected the reply to be a string on each result. Where is the text?**

It's nested. When `result.result.type` is `"succeeded"`, the message is at `result.result.message`, and its `content` is made of blocks. Pick out the first block whose `type` is `"text"`:

```python
for result in client.messages.batches.results(message_batch.id):
    if result.result.type == "succeeded":
        msg = result.result.message
        text = next((b.text for b in msg.content if b.type == "text"), "")
        print(f"[{result.custom_id}] {text[:100]}")
```

In this code, `client` is `anthropic.Anthropic()` and `message_batch` is the batch you created. The `next(...)` expression skips non-text blocks, and its `""` default gives you an empty string when the message has no text block.